**Q: Which Claude Compliance API calls cover Cowork sessions begun in the browser on claude.ai, and do they take a new credential?**

Use the two remote endpoints, which were added on August 3, 2026, for Cowork sessions started on claude.ai web or mobile:

```
GET /v1/compliance/apps/sessions/remote
GET /v1/compliance/apps/sessions/remote/{session_id}/messages
```

The first lists sessions, and the second returns one session's transcript. No new credential is involved: your existing Compliance Access Key works if it holds the `read:compliance_user_data` scope. The release was a beta for Claude Enterprise organizations. On August 26, 2026, the Compliance API session endpoints left beta for Cowork and Claude Code sessions.